**One customer has two accounts with us. How will a grant from Claude Managed Agents say which account, and which scope, the agent is after?**

Through two claims that come from the customer's credential. In a workload authorization grant (beta, available by request), `aud_tenant` carries your identifier for the customer's account, if the credential includes one. `scope` carries the scope configured on that credential, if any.

Give each account an identifier, such as `acme-prod`, for the customer to set as `aud_tenant`, and tell them which scopes to request, such as `tickets:read`. Since neither claim is guaranteed, handle absence. If you use `aud_tenant`, reject a grant without it, check that the account belongs to the customer that `iss` identifies, and issue the token for that account.